**Hearing what a shortcut just erased**

Malik is a blind developer who edits his Claude Code prompts with keyboard shortcuts. After removing a word or a line, he used to go back over the remaining text to confirm what had disappeared.

Claude Code 2.1.218 (July 22, 2026) added screen-reader announcements of deleted text for word and line deletions. The announcements cover these shortcuts:

- `Option+Delete`
- `Ctrl+W`
- `Cmd+Backspace`
- `Ctrl+U`
- `Ctrl+K`

They belong to `--ax-screen-reader` mode, so Malik starts Claude Code with that flag:

```bash
claude --ax-screen-reader
```

When he then presses one of the listed shortcuts, the text that was removed is announced, and he can tell at once whether he cut the part he meant to cut.